The moment a plant system recorded a value can differ from the moment it was read, and the claude-for-manufacturing plugin stores the recording time, with its time zone, in a column called `as_of`. It is one of five columns required on each entity tab row, together with `site`, `source_system`, `source_ref` and `join_status`. Three further columns also appear on all tabs but may be null: `mismatch_class`, `contradicted_by` and `integrity_flags`. The consolidated dataset contract defines this shared set.